**Must I lower `max_tokens` to keep long Claude calls working?**

*A colleague says the only cure for the Python SDK's `ValueError` on big non-streaming requests is asking for fewer tokens.*

Your colleague is missing three other options. The Claude API Python SDK raises that error for non-streaming requests it estimates will exceed about 10 minutes, and each of these suppresses the guard:

1. Add `stream=True` to `messages.create()`, which yields raw events with no final-message accumulation.
2. Move to the `messages.stream()` helper.
3. Override `timeout` explicitly.

The first looks like this:

```python
for event in client.messages.create(
    model="claude-opus-5-6",
    max_tokens=64000,
    messages=[{"role": "user", "content": "Draft a long product manual"}],
    stream=True,
):
    print(event.type)
```

Remember why the guard exists when you pick the third option: idle connections drop.